Beatriz is writing an onboarding tool that installs Claude Code plugins and records each result in a dashboard. She has been picking apart English sentences with pattern matching to learn whether an install worked.

`claude plugin install` has a `--json` flag meant for scripts. With it, Claude Code prints the result as one JSON object on the last line of stdout instead of the human-readable message.

```bash
claude plugin install formatter@my-marketplace --json | tail -n 1
```

Her tool should parse only that last line, because any command the marketplace declares is printed ahead of it. The object always has three fields: `command`, `outcome` (either `ok` or `failed`), and `message`. A usage error, such as an invalid `--scope`, prints no result line and exits `1` with the reason on stderr.